**A missing "checking the forecast" line after switching Claude models**

A chat interface shows Claude's comments before tool calls by reading only `text` blocks from Claude API responses. After a move to another model, the comments could stop showing up. One explanation is that a remark preceding a call has two possible forms: a `text` block, or on some models content inside a `thinking` block. The second form is called a progress update.